**Alerts from a remote machine**

Wei trains models on a remote GPU server. He connects from Ghostty on his laptop over SSH, without tmux, and runs Claude Code on the server. He wants his laptop to show a pop-up when Claude is waiting for him.

Claude Code's desktop notifications can reach Ghostty, Kitty, or iTerm2 over SSH outside tmux, and the right `preferredNotifChannel` value depends on the Claude Code version. On v2.1.326 or later, he keeps the setting at its default, `"auto"`.

Before v2.1.326, he names his terminal instead, using `"iterm2"`, `"kitty"`, or `"ghostty"`. The setting belongs on the machine running Claude Code, which here is the server and not the laptop. In the server's `~/.claude/settings.json`:

```json
{
  "preferredNotifChannel": "ghostty"
}
```

Running `claude --version` on the server tells him which case applies. An iTerm2 user must also enable alert forwarding in iTerm2's settings.